**`cache_control` in a tool-using agent request (Claude Messages API, Python SDK)**

`"cache_control": {"type": "ephemeral"}` does two jobs in a tool-using agent request. On the last entry of `tools`, it caches all tool definitions. On the text block of the final user message, it caches the conversation incrementally, and that conversation includes earlier assistant `tool_use` turns and user `tool_result` turns. The `messages` list below shows the second placement.

```python
messages = [
    {"role": "user", "content": "Can you search for information about Mars rovers?"},
    {
        "role": "assistant",
        "content": [
            {
                "type": "tool_use",
                "id": "tool_1",
                "name": "search_documents",
                "input": {"query": "Mars rovers"},
            }
        ],
    },
    {
        "role": "user",
        "content": [
            {
                "type": "tool_result",
                "tool_use_id": "tool_1",
                "content": "Found 3 relevant documents",
            }
        ],
    },
    {
        "role": "assistant",
        "content": [{"type": "text", "text": "I found 3 relevant documents."}],
    },
    {
        "role": "user",
        "content": [
            {
                "type": "text",
                "text": "Tell me about the Perseverance rover.",
                "cache_control": {"type": "ephemeral"},
            }
        ],
    },
]
```